**Async tools by inference provider**

Async tools work in self-hosted Claude Managed Agents when the inference provider is `anthropic`, `bedrock`, `vertex`, or `foundry`. There are two exceptions to plan for: `gateway` (your own model gateway) and AWS GovCloud. In either case, create the session without `async_tools`, a field that the Java and PHP SDKs call `asyncTools` and the C# and Go SDKs call `AsyncTools`.